**Q: I built a remote MCP server and want Claude users to be able to find it in the directory. Where do I actually send it?**

Use the developer portal at claude.ai/directory/manage. Select **Submit new**, then choose **MCP connector**. That route lists a remote MCP server, meaning an internet-hosted server that provides tools and data to Claude, in Claude's Connectors Directory.

Have a few things ready before you open the portal. The server needs an `https://` URL, every tool needs a `title` and a `readOnlyHint` or `destructiveHint` annotation, and you should already have tested the server in Claude as a custom connector. Your account must be on a paid Claude plan. If what you're submitting is a plugin rather than a connector, it follows the separate plugin submission process.